`bot_authors` is the list, under the `steward:` block in `.claude/skills/steward/SKILL.md` on a repository's default branch, that names the bots whose pull requests Claude Code's PR Steward works on. Removing a bot from it stops PR Steward from starting on that bot's pull requests, and the edit can take up to five minutes to apply.

```markdown
steward:
  bot_authors: ["bot:renovate"]
```

Deleting `"bot:renovate"` here covers `renovate[bot]`. The removal doesn't reach pull requests that already carry the `claude-pr-steward-watching` label. PR Steward continues on each of those until someone removes the label or comments `@claude stop`.